A graduate student on Claude Ultra has heard that his plan has a monthly allowance for calling Claude from code. He opened Settings > Billing at claude.ai, scrolled through the Invoices section, searched his inbox for "Your receipt from Anthropic," and still can't tell what he has.

He is looking for his monthly API credits, which are offered for Max, Ultra, and Team plans, and they are shown in the Claude Console. He should open the Console organization linked to his plan and go to **Settings > Billing** there. All credits appear on that page, each with its amount and expiry date. The two pages share a name but serve different needs: at claude.ai, Settings > Billing holds the invoices for a plan purchased on the web, while the Console page lists the credits.